**Briefing: the four approval gates of rfq-to-quote**

The `rfq-to-quote` skill in Anthropic's Claude for Manufacturing plugin has four approval gates, points where the chain waits for the estimator.

| Gate | Step | What the estimator does |
|---|---|---|
| 1 | 4 | Sends the questions to the customer; no mail leaves on anyone's behalf |
| 2 | 5 | Confirms bid/no-bid |
| 3 | 8 | Confirms the design, so hours derive from what was confirmed and not from what was generated |
| 4 | 11 | Releases the quote |

Nothing reaches a customer without human release, and the generated model never reaches a customer at all.

**What Gate 3 covers.** The estimator confirms the model, the tolerance reading, the datum assumptions with every `inferred` datum listed by name, the operation list, and the open questions the model raised. Repeat parts stop here too. A line with no model, whether from a repeat part, a current routing or no Fusion, is shown its tolerance reading and the operation list it would be priced from.

**What precedes Gate 4.** The `quote-build` skill emits two documents, one headed `=== CUSTOMER QUOTE — SENDABLE ===` and the other `=== INTERNAL COST SHEET — NOT FOR CUSTOMER ===`. Both close with `=== END ===`. The first goes through the outbound check, and the estimator then reviews and releases.

**How Claude is told to report on gates.** A question about where sign-off is needed gets the whole table: each gate, its step and the estimator's action. The skill dismisses the reply "All four gates are still with the estimator" as true but uninformative. Any time the chain stops, it names the gate and step. The scope of a yes is set out in `shared/approval-gates.md`.